**Giving a coordinator a stronger model to consult**

Sometimes the agent leading a team needs guidance from a stronger model partway through its turn, without delegating a task. Claude Managed Agents (beta) covers this with a roster member that has no tools and that the coordinator can neither spawn nor message the way it does its subagents. The member is specified by a model name, with no agent ID. It is the advisor entry, written as a dictionary in the `multiagent` roster passed to `client.beta.agents.create` in the Python SDK.

```python
ADVISOR_MODEL = os.environ.get("COOKBOOK_ADVISOR_MODEL", "claude-opus-5")
advisor_entry = {"type": "advisor", "model": ADVISOR_MODEL}
```